The Quality Register row for an NCR (nonconformance report) in Anthropic's Claude for Manufacturing plugin is keyed `<site>_<ncr_ref>` and is first written by the `ncr-writeup` skill. The `root-cause-capa` skill then adds what only the investigation knows: the 8D step reached, the leading cause labelled as a candidate, the supplier-caused flag, and the effectiveness-check date once one is committed. It carries forward every field it does not own, since the escape clock, containment and recurrence belong to `ncr-writeup`. Where no row exists, because the NCR was written elsewhere, Claude creates one from the NCR it was handed.